Success rates that Claude fills in on a grant options chart in Claude.ai, when no spreadsheet was attached, vary in reliability. They are roughly right for major federal mechanisms and less certain for foundations that don't publish their rates. The chart is useful for showing the shape of the decision. Before writing an application, the user should confirm the figures for that particular dot on the program's own page.